# Questions New Claude Tag Admins Ask About Bundles

**Can my organization use the Bundles endpoints?**
Only if it is a Claude Enterprise organization. The endpoints belong to the Claude Tag API, which is in beta and uses the beta header `experimental-claude-tag-2026-10-21`.

**What goes into a Bundle?**
Access, grouped under a name. Connectors, repositories, plugins, credentials, and domains are typical contents, and a Bundle can optionally carry instructions for Claude. Once the Bundle is attached to a Slack channel or workspace, Claude can work with that team's tools there.

**Who makes a Bundle, and where?**
Organization owners and Claude Tag admins can create one in claude.ai.

**Can a cleanup script delete an old Bundle?**
No. Deleting a Bundle is possible only in claude.ai, by an organization owner or a Claude Tag admin. A script can detach the Bundle from a channel or workspace, which is a different operation from deleting it.

**What can the Claude Tag API change?**
Besides attaching and detaching, it can edit parts of an existing Bundle, including:

- its instructions for Claude
- its GitHub repositories
- the plugins it loads
- its credentials for outside services
- its allowed and blocked domains

**I want Claude to follow a house style in one channel. Do I need a Bundle?**
No. Instructions meant for one Slack channel or one workspace go in that channel's or workspace's Claude Tag settings.

**We keep our configuration in Terraform. Must we write API calls?**
Teams that already use Terraform can manage Claude Tag with Terraform.